The finance lead at a software startup sees formulas in his investor's template that refer to words instead of cell addresses, and he cannot tell where his growth figures should go. Those words are named ranges. According to the 3-statement-model skill in Anthropic's anthropics/financial-services repository, financial model templates often use named ranges for key inputs and outputs.

The skill lists the common ones: revenue growth rates, cost percentages, key outputs (Net Income, EBITDA, Total Debt, Cash) and the scenario selector cell. It tells Claude to review the template's existing named ranges before entering any data, which in Excel is done through Formulas → Name Manager. Claude is then to make sure that inputs are entered in cells that feed into these ranges, so his growth figures would go into the cells behind the revenue growth range.